`thinking.block_binding.prefix_mismatch_behavior` controls how the Claude API treats a thinking block that fails the prefix check, the test that the content before the block still matches what the block recorded. In the Message Batches API, an item that leaves this setting unset never gets the 400 error that reads "The block is bound to a different conversation." This holds on models with preserved thinking, such as `claude-opus-5-6`. The absence of the error doesn't prove that the item's history is unchanged.